The assignment gap check in the `ip-clause-review` skill (Anthropic's claude-for-legal repository, `ip-legal` plugin) examines five elements of an IP assignment: present-tense assignment language, the scope of the assignment, a moral rights waiver, a further assurances clause, and the carveout for pre-existing IP. If any one of the five is missing or weak, Claude is told to flag it at the top of the review memo with a 🔴 (Critical) or 🟠 (High) severity and a specific redline.